**MCP resource modification time: Unix epoch seconds or something else?**

Something else: an ISO 8601 formatted timestamp. In the Model Context Protocol (MCP) specification version 2026-07-28, the modification time is given by `lastModified`, one of the optional annotations that serve as hints to clients about how to use or display a resource. It indicates when the resource was last modified, and a typical value is the string `"2025-01-12T15:00:58Z"`. If your server tracks times as epoch seconds, convert them to ISO 8601 before filling in the field. Clients can use `lastModified` to display modification times or to sort resources by recency.